**OpenTelemetry spans for Claude requests**

OpenTelemetry (OTel) spans are timed records that show where the time and tokens of a Claude request went. Two components produce them. The Claude SDK emits spans inside your own process, one per request it sends. The Claude API emits spans on Anthropic's side, covering the work done inside each request. The Claude Cookbook tracing notebook published on October 13, 2026 described both halves as beta, which means that span names and attributes can change between versions.